Hive inspection logs at a beekeeping cooperative are grouped by apiary, yet inside the agent's container they show up as a flat pile of files named after opaque IDs. The developer would like folders with readable names.

The location of a Claude Managed Agents (beta) file resource, meaning an uploaded file attached to a session, is controlled by the optional `mount_path`. Leave it out and the file lands at `/mnt/session/uploads/<file_id>`, which explains the ID names. Set it, as an absolute path, and it is rooted under `/mnt/session/uploads/`; for example, `/data.csv` becomes `/mnt/session/uploads/data.csv`. In TypeScript:

```ts
resources: [
  { type: "file", file_id: hill.id, mount_path: "/hilltop/log.csv" },
  { type: "file", file_id: river.id, mount_path: "/riverside/log.csv" },
]
```

These files end up at `/mnt/session/uploads/hilltop/log.csv` and `/mnt/session/uploads/riverside/log.csv`. No setup step is needed for the `hilltop` and `riverside` folders, because parent directories are created automatically.